Eight find tools are available when Claude is connected to Close CRM. Templates are named in `find_email_templates` and `find_sms_templates`, and leads in `find_lead_smart_views` and `find_lead_statuses`. Opportunities appear in `find_opportunities` and `find_pipelines_and_opportunity_statuses`. The last two are `find_scheduling_links` and `find_workflows`. The Claude marketplace lists this group among the tools of the Close MCP server, which uses the Model Context Protocol (MCP) to connect Close to Claude.